SSE, short for Server-Sent Events, is one characteristic that the HTTP service behind a Claude support chatbot could have. With SSE, responses stream from the server to the client in real time. The result is a smooth, interactive experience when working with large language models (LLMs) such as Claude. Caching and context retention are the other two characteristics suggested for the same service.